**If I take someone off the test list, do their existing links survive?**

*My understanding was that the list only gates new links. Our Linked billing app is live and has a change under review.*

They don't survive. Removing a test user from a Linked billing app (beta, Claude Platform) ends every connection to the app that the person approved.

Your timing makes this more serious. While a live app's change is in review, the connections that end can include one to a customer's organization. New requests that bill an affected organization typically stop within about 10 seconds. Before you remove anyone during the review, find out which organizations that person connected to your app.